**The final message when text is truncated**

The final message of a streamed turn is what `stream.get_final_message()` returns in the Claude API's beta Python tool runner (`stream=True`). When Claude's text answer is truncated, that shortened text is simply the final message. Code that mirrors the history appends it and stops, because its `stop_reason` is neither `tool_use` nor `pause_turn`.

```python
message = stream.get_final_message()
history.append({"role": "assistant", "content": message.content})
if message.stop_reason not in ("tool_use", "pause_turn"):
    break
```